**Warning cadence in the `/deadlines` skill**

The `/deadlines` skill of the legal-clinic plugin (anthropics/claude-for-legal) reads its deadline warning days from the clinic's configuration file, `~/.claude/plugins/config/claude-for-legal/legal-clinic/CLAUDE.md`. The default thresholds are 14, 7, 3 and 1 days. Warnings do not surface on their own, because the plugin has no scheduled or agent behavior. Whenever `/deadlines` is invoked, the report pulls forward anything that has hit a threshold. The same happens with `/status`, which routes to the skill for deadline checks.